Passing `instructions` (C# and Go: `Instructions`) is optional when creating a Claude Managed Agents dream, the memory-curation job in research preview on the Claude API. The text influences every stage of the pipeline: close reading, merging or dropping entries, and the structure of the output store. It suits high-level guidance, meaning a focus area, content to preserve unchanged, or conventions for the whole store. A Python SDK argument of that kind:

```python
instructions="Focus on coding-style preferences; ignore one-off debugging notes."
```